**Members of `APIError`**

`APIError`, the class for API failures in the Anthropic SDK for TypeScript (`@anthropic-ai/sdk`), has members for the properties that every error body shares. A member is `null` when the body lacks the matching property. With error codes, `APIError` also has `errorCode` and `details`, and the class for a specific code narrows those two members.